# Code review: a telemetry configuration for Claude Desktop on 3P

A colleague proposed this local configuration for exporting telemetry from Claude Desktop on third-party (3P) to an OpenTelemetry collector. The plan also set `OTEL_EXPORTER_OTLP_METRICS_ENDPOINT` in Claude Code's managed settings, to send metrics to a second backend.

```json
{
  "otlpEndpoint": "https://observability.example.com/otlp/v1/logs",
  "otlpHeaders": "{\"Authorization\":\"Bearer <token>\",\"X-Tenant\":\"agency\"}"
}
```

**Comment 1: drop the suffix.** `otlpEndpoint` takes the base address of the collector's OTLP/HTTP receiver. The app appends `/v1/logs`, `/v1/metrics`, and, when traces are enabled, `/v1/traces`. The `/otlp` prefix can stay, since the app keeps it.

**Comment 2: move the token.** `otlpHeaders` is for routing headers, given as a JSON object written as a JSON string, and `X-Tenant` fits. The app would send the `Authorization` header when the value comes from the local configuration file, an MDM profile, or your own bootstrap server, but it doesn't encrypt this value on the device. The Enterprise Admin Console would refuse to save it. Set `otlpHeadersHelper` to the full path of a script on the device that prints `{"Authorization":"Bearer <token>"}`.

**Comment 3: the metrics variable has no effect here.** With `otlpEndpoint` set, all signals go to that address. Sessions in the Claude and Code tabs ignore `OTEL_EXPORTER_OTLP_METRICS_ENDPOINT`, `OTEL_EXPORTER_OTLP_LOGS_ENDPOINT`, and `OTEL_EXPORTER_OTLP_TRACES_ENDPOINT` in Claude Code's own settings on the device, managed settings included. Route the metrics in the collector.

The revised configuration, with an example script path:

```json
{
  "otlpEndpoint": "https://observability.example.com/otlp",
  "otlpHeaders": "{\"X-Tenant\":\"agency\"}",
  "otlpHeadersHelper": "/usr/local/bin/otel-headers"
}
```